One bar in a chart looks too tall to Stefan, a physics lecturer preparing results for a talk. His habit is to describe the spot in words, typing something like "the third bar from the left in the second panel," and hope that Claude picks the right one.

Claude Science, a set of plugins and interactive viewers for analyzing data in Claude chats, offers a more direct way. After Claude runs an analysis, it sends figures, tables, and other files in the chat. Stefan opens the figure, clicks the bar that he wants to question, and writes a comment for Claude.

The same steps apply to tables, and they work for requesting a change as well as for asking a question. To explore results in the interactive viewers, Stefan opens the chat on a computer.